**Runbook: what to log after each Claude API call from Java**

An on-call engineer reading logs from a service built on the Claude Java SDK usually wants three answers: whether the prompt cache was hit, whether the request was refused, and what kind of error occurred if the call threw. One wrapper can record all three.

```java
try {
    Message response = client.messages().create(params);

    System.out.println("cache creation: " + response.usage().cacheCreationInputTokens());
    System.out.println("cache read: " + response.usage().cacheReadInputTokens());

    if (response.stopReason().equals(Optional.of(StopReason.REFUSAL))) {
        response.stopDetails().ifPresent(details -> {
            details.category().ifPresent(c -> System.out.println("Category: " + c));
            details.explanation().ifPresent(x -> System.out.println("Explanation: " + x));
        });
    }
} catch (AnthropicServiceException e) {
    e.errorType().ifPresent(type -> System.out.println("Error type: " + type));
}
```

**Cache lines.** `cacheCreationInputTokens()` and `cacheReadInputTokens()`, both reached through `response.usage()`, are the values used to verify prompt cache hits.

**Refusal lines.** A refusal shows up on the response, as a stop reason of `StopReason.REFUSAL`. The structured `stopDetails()` accompanies it. That accessor is an Optional, and so are the `category()` and `explanation()` inside it, so the code unwraps each level with `.ifPresent(...)`.

**Error lines.** `errorType()` on `AnthropicServiceException` returns `Optional<ErrorType>`. Entries such as `RATE_LIMIT_ERROR` or `OVERLOADED_ERROR` let alerts group failures by kind.

**When refusals end requests.** Check whether fallbacks were enabled, since they are opt-in. If the service runs through a provider that lacks server-side fallback support, the SDK's client-side `BetaRefusalFallbackInterceptor` supplies refusal fallbacks there.